**How do I let an agent call APIs without handing it the keys?**

*Beginner question, sorry! My Agent SDK agent has to reach an API and a repository. Putting secrets where it can read them feels wrong. What do people do?*

The recommended approach for Claude Code and Agent SDK agents is the proxy pattern. You run a proxy outside the agent's security boundary, which is the line separating components with different trust levels, such as the edge of the container or VM that the agent runs in.

The agent sends its requests with no credentials attached. The proxy receives each one, adds the credentials, and forwards it to the destination. Your agent can still use APIs, repositories and cloud services, while the secrets themselves are never exposed to it.